Wei is building a trivia night app where the quizmaster's browser tells every player's browser to show the next question. The signals never arrive, and one method name he tried doesn't work. He is using the command channel, the Zoom Video SDK for Web's feature for custom signaling between participants, and the Zoom plugin's video-sdk/web skill gives three setup rules for it.

- `getCommandClient()` must be called after `client.join()`.
- Listeners must be registered after the join, not before it.
- The Web SDK uses `getCommandClient()`, not `getCmdChannel()`.

Wei should replace any `getCmdChannel()` call with `getCommandClient()`, then move both that call and his listener registration to a point after the join. The skill's `examples/command-channel.md` guide covers command channel messaging.